A system prompt and an agent configuration can share a single Markdown file, with the configuration in the frontmatter and the prompt written as the prose. The Slack × Claude Managed Agents quickstart in anthropics/claude-quickstarts defines its agent this way in `agents/slack-assistant.md`, and it keeps the agent's environment in `environments/slack-assistant.yaml`. Both files are read by the `ant` CLI command `ant apply`.